**Recipe: cached knowledge-base lookups, outer block in Python and inner block in Go**

**Problem.** An agent built on the SDK tool runner (beta) calls a knowledge-base search, and you want prompt caching on the output. A `tool_result` block wraps inner content blocks, and which layer you can mark depends on the SDK.

**Python: mark the outer block.** Assume `search_kb` is a tool defined with the `@beta_tool` decorator.

```python
runner = client.beta.messages.tool_runner(
    model="claude-opus-5-6",
    max_tokens=1024,
    tools=[search_kb],
    messages=[{"role": "user", "content": "Find our refund policy."}],
)

for message in runner:
    tool_response = None
    if message.stop_reason == "tool_use":
        tool_response = runner.generate_tool_call_response()

    if tool_response is not None:
        for block in tool_response["content"]:
            if block["type"] == "tool_result":
                block["cache_control"] = {"type": "ephemeral"}
        runner.append_messages(message, tool_response)

    print(message.content)
```

**Discussion.** The variable is reset to `None` on each pass and filled only on a `tool_use` turn. The response is a plain dict of the form `{"role": "user", "content": [...]}`, so ordinary key assignment edits it. The final `append_messages` call receives the assistant message together with the edited response, and it prevents the runner from appending the original result.

**Go: mark the inner block.** The Go runner exposes no hook for modifying the outer `tool_result` block, so the marking moves into the handler's return value. Here `text` holds the search output:

```go
return anthropic.BetaToolResultBlockParamContentUnion{
	OfText: &anthropic.BetaTextBlockParam{
		Text:         text,
		CacheControl: anthropic.NewBetaCacheControlEphemeralParam(),
	},
}, nil
```

With the Go version, the loop needs no edit step, since the content block already carries its cache setting when the handler returns it.